**Where an `rvn_...` ID goes**

An ID that begins with `rvn_` identifies a review notice, one of the messages that Anthropic sends to an organization, such as a question, a warning or a request to respond by a date. To read that notice through the beta Compliance endpoints of the Claude API, place the ID as a string after `/v1/compliance/review/notices/` in a GET request. The Get Review Notice endpoint has one path parameter for this purpose, named `notice_id`.